**Coding assistant built on Claude: promptable or not?**

Promptable, if people can ask for anything and receive the code Claude writes. Classification on Claude Platform looks at two sides of an offering, and such an assistant is open-ended on both. The instructions are open-ended because end customers (your own customers) type requests in their own words. The output is open-ended too, a label that applies whenever customers can get Claude to produce almost anything, such as code, essays, or a video of any scene.

To be non-promptable, an offering has to reliably limit at least one of the two sides. The promptable classification means each end customer has to be eligible for Enterprise Frontier Safeguards (EFS) when you first serve them with EFS.